**Parsing the conflicting profile out of the error**

*Need the ID of the conflicting profile from `user_profile_already_linked`. Which field?*

None. In Claude Platform OAuth linked billing (beta), that error doesn't name the profile holding the connection, meaning the record that ties a Claude organization to one of your user profiles. What `error_description` does tell you is which side is occupied, through its opening words:

- `This organization already has an active connection`: the organization is connected through another of your profiles.
- `This user profile already has an active connection`: the profile you sent is connected to another organization.

Working backward from a profile won't fill the gap either, because Anthropic doesn't show which organization a profile is linked to. Expect to confirm the organization with your customer.